**Templates that re-render on every call**

A prompt template that fills in today's date each time it runs produces a different `system` or first message from one request to the next. Code that adds context to a message but saves only the user's words has a similar effect: different content ends up ahead of the same thinking. The fix is to render the opening content a single time, announce new values only as they change, keep those announcements in place, and save inserted context with its message. This discipline protects preserved thinking on Claude models such as `claude-sonnet-5-5`.